Lars, a cloud engineer, is renaming things in his AWS account for tidiness. His plan includes pointing his company's Claude encryption key record at a differently named IAM role, and one workspace already uses that record.

That step runs into a rule of the Claude API's CMEK external key configs. A config, the `BetaExternalKey` object, is organization-scoped, and workspaces attach to it. As soon as any workspace references the config, its provider fields become effectively immutable, because existing encrypted data needs the config for decryption. A single referencing workspace is enough.

Lars can read the current settings with the beta Get External Key endpoint, `GET /v1/organizations/external_keys/{external_key_id}`. In the example AWS response, the `provider_config` object holds `kms_arn`, `type`, `region` and `role_arn`. He drops the role change from his cleanup list and treats those provider values as fixed.